**I run Cowork in Claude Desktop on a Max plan, and my tasks show up next to my chats. They'll move to the company org along with the chats, won't they?**

No. On Pro, Max, and Ultra plans, Cowork tasks started since October 6, 2026 run in the cloud, even when you use Claude Desktop. They sit beside your chats, which makes them easy to mistake for chats, but they aren't treated the same way. Cowork tasks in the cloud, scheduled tasks included, don't move when a personal Claude account migrates to a Team or Enterprise organization. Download any files or outputs you want from them before you migrate.